**Could someone paste a working curl command for listing organization invites? I'm also unsure whether the version header is mandatory.**

Here is a call to List Invites (`GET /v1/organizations/invites`), part of the Claude API's beta organization API:

```bash
curl https://api.anthropic.com/v1/organizations/invites \
    -H 'anthropic-version: 2026-10-21' \
    -H "Authorization: Bearer $ANTHROPIC_API_KEY"
```

The `anthropic-version` header is an optional string on this endpoint, and the command above sets it to `2026-10-21`. The key is read from the `ANTHROPIC_API_KEY` environment variable and sent as a bearer token in the `Authorization` header, which is in double quotes so that the shell expands the variable.